To switch off `web_search` or `web_fetch` in Claude Managed Agents, or to allow or shut out domains for one of them, a developer edits the agent toolset rather than the environment's network settings. The relevant fields are `enabled`, `allowed_domains` for sites to permit, and `blocked_domains` for sites to exclude. All three are placed on that tool's `configs` entry.